Claude Code for VS Code had a single product designer in the fall of 2025: Nate Parrott of Anthropic, who later built Claude Design. He worked with two engineers to reimagine everything Claude Code does for a friendly interface outside the terminal, and the beta shipped at the end of September. By his account, once Opus 4.5 arrived in November, the engineers shipped far more than before while he kept delivering at his usual pace, and he needed a way to catch up.